# How to move a user's Claude Desktop data to a new computer (Claude for Government)

Conversations and projects in Claude Desktop on Claude for Government do not sync between devices, so a new computer needs a deliberate transfer. Relocating the application data directory is not an option: it is fixed for each user and sits outside the Windows roaming profile. Two routes are available.

## Route 1: an administrator copies the folders

1. Locate the user's data on the old device. Conversation content is under `%LOCALAPPDATA%\Claude-3p` (Windows), `~/Library/Application Support/Claude-3p` (macOS) or `~/.config/Claude-3p` (Linux). Code session transcripts are stored apart from it, in `~/.claude/projects`.
2. Copy the folders that hold the data with your endpoint management tools.
3. Check the new device first, because the copy replaces any Claude Desktop data already there.

The same copy works as a backup.

## Route 2: the user exports and imports

1. An administrator turns on **Export and import between computers**. It is off by default, and users cannot export without it.
2. The user saves a zip file of their computer account's Claude Desktop data.
3. The file is imported on the other computer.

The zip file is unencrypted, and any user in the same tenant who has the setting on can import it. It never passes through the Claude for Government service, which keeps no record of exports or imports.

## Seeing route 2 transfers

With a **Telemetry endpoint** set, your OpenTelemetry collector receives a `custom3p_device_transfer_completed` log record for every saved export and every finished import. Each record gives the user, the direction and the number of sessions. No such records arrive while **Application event level (Claude Desktop)** is **Off**.